# Briefing: validation in `/plugin-dev:create-plugin`

**Subject.** Phase 6, Validation & Quality Check, of `/plugin-dev:create-plugin`, the guided plugin-building command in the plugin-dev plugin for Claude Code. The phase runs after the components are implemented and before testing.

**The general check.** Claude opens the phase by running the plugin-validator agent over the plugin. The check covers five areas: manifest, structure, naming, components and security. Claude is told to address critical errors and to fix those warnings that indicate real problems.

**Checks that depend on the plugin's contents.** Three further steps apply only when the plugin has the component in question.

- Skills go to the skill-reviewer agent, which looks at description quality, progressive disclosure and writing style.
- Agents are inspected for clear `<example>` blocks and specific triggering conditions, and their files are run through validate-agent.sh.
- Hooks are checked by running validate-hook-schema.sh on `hooks/hooks.json`, testing hook scripts with test-hook.sh, and verifying that `${CLAUDE_PLUGIN_ROOT}` is used.

**Background on the agent check.** An agent meets validate-agent.sh twice. In Phase 5, Claude hands the agent-creator agent a description of the job and receives an identifier, a whenToUse with examples and a systemPrompt. Claude builds the agent's markdown file with frontmatter and system prompt, adds a suitable model, color and tools, and validates it with that script. Phase 6 runs the script again.

**What the user sees.** Claude presents a summary of the validation results, any remaining issues and an overall quality assessment. It then asks: "Validation complete. Issues found: [count critical], [count warnings]. Would you like me to fix them now, or proceed to testing?"